**I keep getting a 404 when I POST to `/v1/organizations/claude_code/managed_settings/rbac_group_default`. I've checked the URL three times. What's wrong?**

The path may well be correct, because this endpoint answers `404` in two cases that have nothing to do with a typo. The first is a missing beta header. Every request that updates the default Claude Code managed settings has to carry:

```
anthropic-beta: ce-claude-code-managed-settings-2026-10-06
```

The second is an organization that is not enabled for this beta. The Claude Code Managed Settings API is in beta and is offered to Claude Enterprise organizations only. Add the header first. If the `404` persists with the header spelled exactly as above, check whether your organization is enabled for the beta.